Asking one question about two pictures from different places needs only a single Claude API request in C#. List the encoded PNG first, the linked image second and the question last, all in the same user message. Then send it with `client.Messages.Create`, using a `MessageCreateParams` that names `claude-opus-5-6` and sets `MaxTokens` to 1024. Each picture is its own `ImageBlockParam`.

```csharp
var content = new List<ContentBlockParam>
{
    new ImageBlockParam { Source = new Base64ImageSource { Data = imageData, MediaType = MediaType.ImagePng } },
    new ImageBlockParam { Source = new UrlImageSource { Url = "https://example.com/chart.jpg" } },
    new TextBlockParam { Text = "What is in these images?" },
};

var response = await client.Messages.Create(new MessageCreateParams
{
    Model = "claude-opus-5-6",
    MaxTokens = 1024,
    Messages = [new UserMessageParam { Content = content }],
});
```